Two teams at an auction house share one versioned schema for lot descriptions, and their rule is that what sits in the repository is what gets sent. A TypeScript developer wiring Claude into the cataloging tool wants to be sure the SDK doesn't adjust the definition on the way out.

With structured outputs, the Claude API makes its response follow the JSON schema in the request. The TypeScript SDK helper `jsonSchemaOutputFormat()` transforms that schema first unless told otherwise. A second argument turns the behavior off:

```typescript
const response = await client.messages.parse({
  model: "claude-opus-5-6",
  max_tokens: 1024,
  messages: [{ role: "user", content: lotNotes }],
  output_config: {
    format: jsonSchemaOutputFormat(lotSchema, { transform: false })
  }
});
```

Now `lotSchema` goes out unchanged, so it has to be acceptable as written. Every object needs `additionalProperties` set to `false`, and unsupported schema features must be removed because they return a 400 error. Keywords outside JSON Schema, such as OpenAPI's `nullable`, should be taken out too.